**Filling in the body of a tool function**

*A chatty beginner:* Hi! I've got my `GetWeatherInput` struct with a `City` field and I'm staring at an empty function. What goes in, what comes out? I just want Claude to receive a line of text.

*Answer:* For `toolrunner.NewBetaToolFromJSONSchema` in the Anthropic Go SDK (part of the beta tool runner), the handler receives a `context.Context` and your typed input struct. It returns two values, an `anthropic.BetaToolResultBlockParamContentUnion` and an `error`. Text goes in the union's `OfText` field as a pointer to a `BetaTextBlockParam`:

```go
func(ctx context.Context, input GetWeatherInput) (anthropic.BetaToolResultBlockParamContentUnion, error) {
    return anthropic.BetaToolResultBlockParamContentUnion{
        OfText: &anthropic.BetaTextBlockParam{
            Text: fmt.Sprintf("The weather in %s is sunny, 72°F", input.City),
        },
    }, nil
}
```

Note the `&` before the text block and the `nil` error on success.